# Skip the session audit and look at the earlier content

Hunting for crossed sessions or swapped users won't explain a Claude thinking block that the API calls foreign. With preserved thinking, the prefix check examines only the content placed before the block, so the rejection means that content differs now. Start from the position at the front of the 400 message, for example `messages.1.content.0`, and see whether the message continues by naming the change. Similar-looking errors exist, so confirm that the wording is "Invalid `signature` in `thinking` block. The block is bound to a different conversation".